Section 9.4.1, General Approach, opens the statistical analyses in a protocol generated by Anthropic's clinical-trial-protocol skill (anthropics/life-sciences repository). Categorical data are summarized as n (%), and continuous data as mean ± SD, median, range/IQR, min and max. Inference uses alpha 0.05, two-sided unless specified, with 95% confidence intervals for treatment effects. Pre-specified covariates include age, sex, baseline primary endpoint value and stratification factors. The skill tells Claude to generate all subsections from 9.4.1 to 9.4.9 with detailed methods.